**Nobody on my team turns on Auto mode. Everyone stays in Manual. Can our gateway skip the Auto mode review requirement for Claude Desktop?**

No. The name suggests that it matters only to Auto mode, but it reaches further. An LLM gateway for Claude Desktop on 3P (third-party) must pass the Auto mode review through, and that requirement affects two things: Auto mode itself, and the review of shell commands in **Manual** mode. A team that works entirely in Manual mode still depends on it.

If people do adopt Auto mode later, check streaming too. The gateway must stream responses without buffering, a separate requirement that affects Auto mode verdicts as well as the compaction of long conversations.